If your Claude monthly recap shows cards that match an observation with a next step, like creating a project or a skill, it was saved in the older layout and stays that way until you regenerate it. Expect at most three cards on iOS and Android and at most four on the web and Claude Desktop. Choosing what to hand off and keep is called Delegation, the context you give Claude is Description, weighing what comes back is Discernment, and how you represent AI use in your work is Diligence. These are the four AI fluency skills. Recaps require memory and a Free, Pro, Max, or Ultra plan.